**Q: Never used Health Connect. Where do I get it so Claude can look at my fitness data?**

There are two places to look: your Android device's settings, where you can find Health Connect, or the Google Play Store, where you can download it. Health Connect is Android's central hub for health and fitness data from apps and wearables, and Claude for Android reads your health data through it. Once it's set up, connect the fitness apps whose data you want Claude to see.

Check your eligibility as well. Health features in Claude for Android are in beta, available only on Pro, Max and Ultra plans, limited to users in the US, and need Android 14 or later.